**Our Enterprise Grid has two Claude organizations, ours and a sister division's. One of their people gets "Claude can't work with you in this conversation" in a shared Slack channel. I figured adding her to our workspace would be enough. Is it?**

That covers only half of the fix. When another Claude organization is also paired to a workspace in the Grid, Claude Tag needs two changes: add the sender to a workspace paired to your Claude organization, and use a channel that belongs to that workspace alone. So add her to your paired workspace, then have her mention Claude in a single-workspace channel there instead of the shared one. If the fix worked, her next mention won't get the notice.